The sole engineer on a meal-planning app wants users to sign in with an emailed link or a one-time code instead of a password, and later with passkeys. She uses Descope and adds the Descope plugin to Claude. Its `descope-auth` skill integrates Descope authentication into applications. It is meant for implementing login, signup, passwordless auth (OTP, Magic Link, Passkeys), OAuth, SSO or MFA, so all three sign-in methods she has in mind are on its list. The skill detects the framework that the project uses and gives guidance targeted to it. When she later adds OAuth login or multi-factor authentication, the same skill covers those tasks as well.